After her company started offering Cowork on its own server, Dana, a data engineer, noticed that some repository files from her project were on the server and others weren't. The company deploys Claude Desktop with its own model provider, and she had added the files through the GitHub connector, which copies them to the computer.

If her work is imported to the organization's server, the copies that nobody changed go there as ordinary files. Without an import they stay on her computer, and Claude Desktop doesn't say so.

A repository's copies also stay on the computer in three cases: not all of them fit, she has shared the project there, or Claude Desktop signs in to the server with a shared key and not as her. In these three cases Claude Desktop names the repository.